Restaurant menus reach a catering comparison site in two forms: PDF attachments emailed by caterers, and links to PDFs on caterers' websites. The Java backend strips text out of both with a homemade extractor before asking Claude about prices.

The Claude API takes PDFs as document input, so the file itself can go into the request. In the Claude Java SDK, a document block is built with `DocumentBlockParam.builder()`, and the `.source(...)` call says where the PDF comes from. `Base64PdfSource` carries base64-encoded data, which suits the attachments. `UrlPdfSource` carries a URL, which suits the links. `.title(...)` is optional.

```java
DocumentBlockParam emailed = DocumentBlockParam.builder()
    .source(Base64PdfSource.builder().data(base64String).build())
    .title("Spring Menu")   // optional
    .build();

DocumentBlockParam linked = DocumentBlockParam.builder()
    .source(UrlPdfSource.builder().url("https://...").build())
    .build();
```

Wrap either block in `ContentBlockParam.ofDocument()` and send it with `.addUserMessageOfContentBlockParams(...)`.